**Q: Before I let a cleanup script loose: a plain DELETE on a Confluence page only sends it to the trash, right? I don't want anything gone for good.**

Right. Deletes in the Confluence Cloud API are soft, so DELETE moves content to the trash by default. A call like this trashes the page:

```
DELETE /api/v2/pages/{id}
```

Permanent deletion needs the `?purge=true` parameter. The confluence-api skill's reference in Anthropic's claude-tag-plugins repository attaches two conditions to it: purging is admin only, and it only works on content that is already in the trash. Removing a live page for good therefore takes a normal DELETE first and a purge by an admin afterwards. Leave `?purge=true` out of your script and its deletes stay soft.